**Sandbox mount or message block for a Managed Agents input?**

*I've uploaded a sales dataset and a screenshot through the Claude Files API. Do both reach my agent the same way?*

Managed Agents accepts an uploaded file through either of two routes. The first is a session resource, where the file is mounted in the session's sandbox under `/mnt/session/uploads`. That mount is read-only, so the agent can open the dataset there but can't overwrite it. The second route is a message: put the `file_id` (the identifier returned at upload) in an `image` or `document` block of a `user.message` event. For your case, mount the dataset and send the screenshot in an `image` block. This works with all models on the Claude API, Claude Platform on AWS and Claude Models on Google Cloud (Anthropic managed).